**We run Managed Agents on more than one cloud. I assumed each platform has its own beta flag and version string for archiving session threads. Do I need a lookup table?**

Not for those two headers. The example requests for the Archive Session Thread endpoint (beta) use identical values on the Claude API, on Claude Platform on AWS and on Google Cloud (Anthropic managed):

```
anthropic-version: 2026-10-21
anthropic-beta: managed-agents-2026-04-01
```

What does change between the three is the host, the authentication and how a workspace is named. The Claude API example sends an API key as a bearer token, the AWS example signs with SigV4, and the Google Cloud example sends a `gcloud` access token.